The Code with Claude session "Building with Claude on Google Cloud" centered on building a feedback app live. Its description named the tools for the job, saying the app would be built "using Claude and Google Cloud alongside subagents, MCP servers, and custom skills." Claude and Google Cloud, the two names in the session's title, were therefore listed together with three further components: subagents, MCP servers and custom skills.